**Split metadata for OAuth through an MCP tunnel**

Split metadata is a method for OAuth sign-in through an MCP tunnel in Claude Enterprise in which the metadata documents list one hostname for browsers and a tunnel hostname for Claude. It fits when no case for the alternative, Tunnel OAuth configuration, applies. That means no clients on your network read either document to sign in, you can edit both, you accept tunnel hostnames in them, and the authorization server doesn't add its own issuer to the redirect after sign-in. As a trade-off, the `issuer` changes for each application that validates it, and connected members might need to connect again.